Browser steps that Claude takes in Chrome or in Claude Desktop's built-in browser skip Auto mode's check, and mostly skip asking the user, under one permission mode since v20.24353.0 of 2027-01-05 in third-party (3P) deployments. Ask and deny rules remain in force there. The mode is Bypass permissions, labeled Skip all approvals in tasks, and an administrator who doesn't want it available gives `disableBypassPermissionsMode` the value `true`.